**Code review: moving a coding agent to Claude Opus 5.6**

A pull request upgrades an agentic coding service from Claude Opus 5 to Claude Opus 5.6. The service uses the Claude Messages API through the Python SDK, and the submitted call reads:

```python
response = client.messages.create(
    model="claude-opus-5-6",
    max_tokens=4096,
    thinking={"type": "disabled"},
    messages=[{"role": "user", "content": task}],
)
```

**Comment 1: remove `thinking`.** Claude Opus 5.6 answers `thinking: {"type": "disabled"}` with a 400 error, whichever effort level is set. Code that used to run with thinking off should omit the field. Adaptive thinking is always on for this model, which makes effort (the parameter controlling how many tokens Claude spends) the main control over thinking and request cost.

**Comment 2: state the effort level.** With no `output_config`, this call drops a level without saying so. Claude Opus 5 defaults to `high`, while Claude Opus 5.6 defaults to `medium`. Add `output_config={"effort": "medium"}` as the starting point, then test the other levels on our tasks. All five are supported. Use `low` where quality holds and go higher where the quality gain justifies the cost. Results from our Claude Opus 5.5 experiments need retesting too, because the same level yields a different amount of thinking on Claude Opus 5.6.

**Comment 3: raise `max_tokens`.** On Claude Opus 5.6, thinking tokens count toward this limit even if the thinking content is not returned, and 4096 leaves little room. Agentic coding should use 128,000, the model's maximum. Non-coding work at `xhigh` or `max` would begin at 64,000.

**Comment 4: stream.** A limit of 128,000 tokens is large enough that the response should be streamed.